# Worked example: showing an admin the Claude Office add-in's storage on a Windows PC

An employee opens the Claude Office add-in in Excel on a Windows laptop and finds an empty chat history. The IT admin doubts that the chats are still on the machine and prefers to look before running any script. That is possible, because the add-in's storage folders are plain and can be read without running anything. The export-data guide of the claude-for-msft-365-install plugin suggests pointing a skeptical admin straight at them.

The admin pastes `%LOCALAPPDATA%\Microsoft\Office\16.0\Wef\webview2` into File Explorer and sees two account folders. In each one, the admin opens `<account>\2\[n]\EBWebView\Default\IndexedDB\`. Folders at this level take their names from the origin, meaning the `scheme://host:port` that serves the add-in. Under the first account sits `https_pivot.claude.ai_0.indexeddb.leveldb`.

To learn what the two account folders are, the admin then runs the plugin's Windows export script without arguments:

```powershell
.\scripts\export-addin-data.ps1
```

Called this way, the script reports which Office account folders exist on the machine and puts a label on each. Both export scripts also print the storage paths in their help, through `Get-Help` for the PowerShell script and `--help` for the macOS script `export-addin-data.sh`.

It turns out that the employee recently signed Office into a second account. The chats were created under the first account, so the add-in was reading a different folder and the history looked gone. The employee signs back into the original account and the chats reappear on their own. No files are copied. The guide says to check this case first precisely because it requires no recovery.